**Differential diagnosis: an MCP server refuses the agent**

*Symptom.* A Claude Managed Agents session reports an authentication error from an MCP server. The session was given a vault, the beta per-user credential collection (header `managed-agents-2026-04-01`). Two causes look alike.

**Cause A: no token was sent.** When no credential's `mcp_server_url` matches the server, the platform connects unauthenticated, and a server that requires authentication rejects the attempt. Compare the stored URL with the server's URL.

**Cause B: a token exists but is not accepted.** For an `mcp_oauth` credential, test it with the Python SDK:

```python
validation = client.beta.vaults.credentials.mcp_oauth_validate(
    credential.id,
    vault_id=vault.id,
)
print(validation.status)
```

`valid` calls for no action on the token. `unknown` signals a 5xx, a 429 or a network failure, so wait and retry. `invalid` means that the grant is gone or the OAuth server answered the refresh with a 4xx rejection, and the end user must re-authorize.

An excerpt of a failed result:

```json
{
  "has_refresh_token": false,
  "status": "invalid",
  "mcp_probe": {
    "method": "initialize",
    "http_response": {
      "status_code": 401,
      "content_type": "application/json",
      "body": "{\"error\":\"invalid_token\"}",
      "body_truncated": false
    }
  },
  "refresh": {"status": "no_refresh_token", "http_response": null}
}
```

Here the `initialize` handshake step drew a 401, and no refresh token was available to obtain a new access token.

*Treatment for B.* After re-authorization, new secret values are stored with an update. A rotation of both tokens looks like this, with `refresh_token` nested under `refresh`:

```python
client.beta.vaults.credentials.update(
    credential.id,
    vault_id=vault.id,
    auth={
        "type": "mcp_oauth",
        "access_token": "xoxp-new-...",
        "expires_at": "2099-12-31T23:59:59Z",
        "refresh": {"refresh_token": "xoxe-1-new-..."},
    },
)
```

An update cannot alter `token_endpoint` or `client_id`. If either has to change, archive the credential and create a new one.